Sam is setting up a simple hand-raising queue for Zoom town halls. Faced with the lists of permissions, he is tempted to ask for all of them in case a later feature needs one.

The Zoom Apps security guide in the partner-built Zoom plugin (anthropics/knowledge-work-plugins) advises otherwise, under the principle of least privilege: "Only request the OAuth scopes and SDK capabilities you actually need." The rule applies to both kinds of permission. SDK capabilities, declared through `config()`, authorize the contextual SDK, which the guide rates low risk because it is scoped to the current context. OAuth access tokens authorize the server-side REST API, rated medium risk for its broader data access to users, meetings and recordings.

Sam should go through what his queue really does, request the scopes and capabilities for those features, and leave out the rest.